Building a reviewer that can spread a stack of contracts over many background agents takes one create call in Claude Managed Agents (beta). The capability, dynamic workflows, is switched on through the `multiagent` field with the `multiagent_20261001` type, which is unavailable on Amazon Bedrock. In TypeScript the call is awaited:

```typescript
const agent = await client.beta.agents.create({
  name: "Contract Reviewer",
  model: "claude-opus-5-6",
  system,
  tools,
  multiagent: { type: "multiagent_20261001", workflows: { type: "enabled" } },
});
```

Python, from SDK 1.13.0, passes keyword arguments to `client.beta.agents.create`, ending with `multiagent={"type": "multiagent_20261001", "workflows": {"type": "enabled"}}`. The `system` text should state when a run is warranted.